Whenever a deal moves from prospect to signed, a sales CRM's backend deletes the agent's note about it and writes a fresh copy under a different location with revised text. That takes two requests, and a crash between them loses the note.

Claude Managed Agents (beta) can do the move and the rewrite in one request. The note is a memory, a text document in a persistent memory store, and UpdateMemory changes it by its `mem_...` ID. The request can set `content`, `path` (which renames it), or both:

```http
POST /v1/memory_stores/{memory_store_id}/memories/{memory_id}
anthropic-beta: agent-memory-2026-07-22

{"path": "<new path>", "content": "Signed. Kickoff call scheduled."}
```

Sending only `path` renames the memory, and sending only `content` rewrites the text. The method is `POST`, and a memory is limited to 100KB.